Only one Anthropic dependency sits in the build file of a Java freight-invoice matcher, and its developer is now pointing the service at Claude Opus 4.6 on Amazon Bedrock's `bedrock-runtime` endpoint. The Anthropic Java SDK needs two artifacts for this, both on major version 2. In Gradle:

```groovy
implementation("com.anthropic:anthropic-java:2.+")
implementation("com.anthropic:anthropic-java-bedrock:2.+")
```

In Maven, `anthropic-java` and `anthropic-java-bedrock` (group `com.anthropic`) each take the range `[2.0.0,3.0.0)` as their version.

Major version 2 is the last one before API version `2026-10-21`. Claude models numbered 4.6 or lower don't support `2026-10-21` on Bedrock, and requests that send it can return a 400 error, so the developer keeps these bounds in the build. To run the example that lists available models, she also adds AWS's Bedrock client, `software.amazon.awssdk:bedrock`.